The Infrastructure Working Group of the Model Context Protocol (MCP) project builds and maintains MCP's shared infrastructure and automation. Its charter names three kinds of deliverables. The first is working infrastructure, the second is automation repositories, and the third is documentation that explains how to use and maintain both. Protocol design, SDK design and release decisions fall outside the group's scope.